**How do I show Claude's thinking while a response streams in Ruby?**

I'm looping over a stream from `client.messages.stream` in the Anthropic Ruby SDK. Text events work fine, but which event carries the thinking, and what is the signature one for?

**Answer:** Match `Anthropic::Streaming::ThinkingEvent`. It has two attributes: `event.thinking` is a String, and `event.snapshot` holds all the thinking accumulated up to that point. The signature arrives separately as `Anthropic::Streaming::SignatureEvent`, whose `event.signature` is the signature from a `signature_delta` event.

```ruby
stream.each do |event|
  case event
  when Anthropic::Streaming::ThinkingEvent
    event.thinking # String
    event.snapshot # The accumulated thinking so far
  when Anthropic::Streaming::SignatureEvent
    event.signature # Signature from a signature_delta event
  end
end
```

Here `stream` is the `MessageStream` that `client.messages.stream` returns, an `Enumerable` that emits events.